**Comparing pay against the market and against bands**

Market comparisons, an analysis of band placement and recommended adjustments are the outputs of one compensation workflow that Claude can run in Cowork or Claude Code. It accepts either of two inputs: uploaded compensation data, or the user's description of their bands. Equity refresh modeling falls within its range, alongside benchmarking and band placement. The workflow is the `/comp-analysis` slash command of Anthropic's HR Plugin (`human-resources`):

```
/comp-analysis
```